Lucía works on tooling at a veterinary clinic chain. No ready-made integration exists for the clinics' in-house scheduling system, and she would like Claude to generate the starting code for one instead of writing it from a blank file.

The official `mcp-server-dev` plugin for Claude Code lets Claude scaffold an MCP server, the component that gives Claude Code access to a tool, database or API through the Model Context Protocol. In a terminal she runs `claude`, then enters this at the Claude Code prompt:

```
/plugin install mcp-server-dev@claude-plugins-official
```

A panel opens, and she picks **Install for you (user scope)** so that the plugin is installed for all her projects. The message `Plugin is now active.` marks the install as finished. These steps apply to the terminal; the VS Code extension and the desktop app have their own plugin installation instructions. Next she runs `/mcp-server-dev:build-mcp-server` to begin building.